`terraform plan`, repeated with an `org:admin` credential, is how to resolve an error on Claude API service account or federation resources in Anthropic's beta Terraform provider. The error arises when the login or federation profile lacks that scope. Give the provider block that manages the resources a credential with `org:admin`, leave the state entries in place, and plan again. Any resource that really no longer exists then appears in the plan as one to create.